**A custom allow list that dropped a built-in rule**

Rahul automates release chores with scheduled tasks in Claude Code and uses auto mode. He wrote his own list of allowed actions in `autoMode.allow` and left out the `"$defaults"` entry. A teammate warned him that doing so also took away the built-in rule on scheduled-task prompts.

The warning described earlier behavior. Claude Code 2.1.316 (October 31, 2026) changed auto mode so that an `autoMode.allow` list without `"$defaults"` no longer removes the built-in rule on scheduled-task prompts.

Rahul runs `claude --version`. On 2.1.316 or later, that rule stays in place whether or not his `autoMode.allow` list contains `"$defaults"`. The change named only the rule on scheduled-task prompts, so he does not take it as a promise about any other built-in rule.